Mei is wiring a "hide this run" button into an admin dashboard for her company's support agents. Her database row for each memory-cleanup run holds several identifiers, one for the memory store, one for a session and one for the run itself, and she is unsure which belongs in the request.

The button maps to Archive a Dream in the Claude API's Dreams API, which is in research preview. A dream is the asynchronous job that reorganizes a memory store. The endpoint has exactly one path parameter, `dream_id`, a string holding the ID of the dream to archive. Dream IDs have the form `drm_...`, so Mei should pick the column whose values begin that way and place it in the path:

```
POST /v1/dreams/{dream_id}/archive
```

Her button should appear only for `completed`, `failed`, or `canceled` dreams and warn users that archiving is irreversible.